Homeowners spend an hour with a renovation planner built on Claude Opus 5.6, picking tiles and paint. Near the end, the app asks Claude to sequence plumbers, electricians and inspections into one timeline, and the result looks less considered than similar questions asked at the start of a session.

This matches a known pattern in adaptive thinking, where Claude determines for every request whether to reason and for how long. Thinking per request tends to drop as a conversation grows. A hard turn that arrives late should therefore be steered from the prompt. Since the app knows which turn is the timeline step, it can end that user message with:

```text
Please think hard before responding.
```

The line affects that one turn, and the cached prompt stays as it is. To verify the effect, the developer can compare `thinking_tokens` in the response's `usage` with and without the line.